Rollback of a self-hosted Claude Managed Agents upgrade needs a key check whenever the agent identity signing key has changed or leaked. The old release starts from its old values files or Compose directory. Where those hold or name an earlier key, replace it with the key in use and its files first. In that case, also bring `published_key_files` in line with the settings in use, since the old list can return a leaked key to your key set.